# How to list every Connector in a Claude Enterprise organization

These steps retrieve all Connectors (remote MCP servers that the organization has added for its members) with the beta Connectors API. The API works for Claude Enterprise organizations only, not for Claude Platform (Claude Console) organizations or organizations with HIPAA readiness enabled.

**1. Pick a credential.** List Connectors accepts an Admin API key that carries the `read:connectors` scope or the `read:org_audit` scope. It also accepts a Compliance Access Key with the `read:compliance_org_data` scope, but only while the Compliance API is enabled.

**2. Send the beta header on every call.** The header is `anthropic-beta: ce-connectors-2026-09-16`. Leaving it out produces a `404` that looks exactly as if the endpoint did not exist.

**3. Request the first page.** The `limit` parameter sets the page size. It defaults to 20 and accepts values from 1 to 100.

```bash
curl 'https://api.anthropic.com/v1/organizations/connectors?limit=100' \
    -H 'anthropic-version: 2026-10-21' \
    -H 'anthropic-beta: ce-connectors-2026-09-16' \
    -H "Authorization: Bearer $ANTHROPIC_API_KEY"
```

**4. Read the response.** Connector objects are in the `data` array, ordered from the newest addition to the oldest. Removed connectors are absent.

**5. Follow the cursor.** The response also has `next_page`, which is either a token or null. When it holds a token, pass it unchanged as `page`, since the cursor is opaque:

```bash
curl -G https://api.anthropic.com/v1/organizations/connectors \
    -d limit=100 \
    --data-urlencode "page=$NEXT_PAGE" \
    -H 'anthropic-version: 2026-10-21' \
    -H 'anthropic-beta: ce-connectors-2026-09-16' \
    -H "Authorization: Bearer $ANTHROPIC_API_KEY"
```

Repeat this step until `next_page` is null.

**6. Fetch role grants separately.** To learn what each RBAC Role grants for a connector, call the List Connector RBAC Roles endpoint, because List Connectors does not return it.